# Field guide: where each trace of cloud session work ends up

A claude.ai chat in a Claude Enterprise organization can continue in a session in the cloud, and the Compliance API returns it as one chat. Suppose a user asks for a sales summary. Claude writes a script, delegates data gathering to a subagent, and hands over a spreadsheet. Here is where each trace can be found.

**Claude's tool calls.** They are in each message's `content` from Get chat messages, as `tool_use` blocks paired with `tool_result` blocks by `tool_use_id`.

**The handoff to the subagent.** The chat contains the delegation and the result that came back, along with any files and artifacts that the subagent creates or sends.

**The subagent's web and connector calls.** These, and its other tool calls, are missing from the chat. Read the remote session transcript for them, and note that it doesn't mark them as a subagent's.

**Deeper nesting.** When the subagent runs a skill or starts another subagent, the calls made inside are not always returned. A missing call at this depth does not show that none occurred.

**The script's scratch files.** Intermediate files that Claude never gives the user stay in the session. Neither `files` nor `generated_files` mentions them, and no endpoint can download them.

**The hosts that the script contacted.** No endpoint lists the network connections that a session attempts. The returned tool calls and results are the only view of network activity.

**The delivered spreadsheet.** It has an ID in one of the message's file arrays. If that array is `generated_files`, fetch it from `/v1/compliance/apps/chats/generated-files/{id}/content`; the generated-file endpoints accept all IDs listed there.